Finding that Anthropic's service principal is already in your Entra tenant doesn't block Claude's customer-managed encryption keys (CMEK) setup on Azure Key Vault. In the portal, carry on to the next step: open **Microsoft Entra ID > Enterprise applications**, remove the application-type filter that is applied by default, and look up `anthropic-cmek-client-us`. On the command line, you still need the principal's `id` after `az ad sp create` reports "already exists", and this command prints it:

```bash
az ad sp show --id 8635ae1a-3e5d-44e8-a4ed-e0f614466f87 --query id -o tsv
```